# Worked Example: Nested AGENTS.md Files on a Read in Claude Code

Suppose Claude Code's built-in agents-md mod is set to `claude-md-and-agents-md`, one of its two modes that load `AGENTS.md`, and the project holds `services/AGENTS.md`, `services/api/AGENTS.md` and `services/api/main.ts`.

**First read.** The `Read` tool opens `services/api/main.ts`. The mod's hook calls `$.fs.ancestors` with `below: root`, which covers only the directories strictly between the project root and the file. Both `AGENTS.md` files arrive as `context` after the tool result. Each is framed `Contents of <path>:`, identical byte for byte to the engine's framing of a nested `CLAUDE.md`, and size does not matter. A file would have been skipped had it already been among the context's instruction files, or had a `CLAUDE.md` in its directory claimed or imported it.

**Second read.** Reading under `services/api` again attaches nothing, because each file is given once per agent loop and conversation. A compaction or `/clear` starts that count over.

**A fork.** The Agent tool now starts a fork, which shares its parent's prompt prefix. The `agent.spawn` hook on `fork: true` copies the parent's delivered files to the fork's loop, so the fork is not given them again. A resumed fork keeps its own set. Forks that no tool call starts (`/fork`, `/subtask`, `/btw`'s fork key, all with an empty `tool_use_id`) begin with an empty set, since they may hold an older transcript than the parent's.

**A move.** After `/cd`, a host's directory change or a worktree move, the live `$.session.root()` call gives the current root, and a moved root restarts the delivered sets and the decision about falling back to `AGENTS.md`. Files outside the root get nothing. Neither does any file under `--bare` with its `CLAUDE_CODE_SIMPLE`, or under `CLAUDE_CODE_DISABLE_ATTACHMENTS`, which are both checked on every Read through `$.env.get`.